**We already use Azure Identity. Must we hand-code the Entra request for Claude?**

*Our AKS app uses `DefaultAzureCredential` everywhere, and I'd hate to add a raw HTTP call just to federate to the Claude API.*

You can skip the raw call. Get the Entra token from the Azure Identity client library, using `DefaultAzureCredential` with the scope `api://<APP_ID>/.default`, where `<APP_ID>` is the client ID of your Claude API audience app registration. The library reads `AZURE_FEDERATED_TOKEN_FILE`, `AZURE_CLIENT_ID` and `AZURE_TENANT_ID`, the variables that Entra Workload Identity's webhook injects into the pod, and it handles the Entra exchange. Supply the token to the Anthropic SDK through `identity_token_provider` in Python, or the equivalent option in your language, such as `identityTokenProvider` in TypeScript. The SDK then handles the Anthropic exchange and refresh.